# Comparison: `ZoomVideoSDKErrors` and `RecordingStatus` in Zoom Cloud Recording

Two types appear throughout cloud recording code for the Zoom Video SDK on Windows. One is the result of a call, and the other describes the state of the recording. The cloud recording guide in the partner-built Zoom plugin (anthropics/knowledge-work-plugins) shows where each is used.

## Methods and their return types

The interface `IZoomVideoSDKRecordingHelper` holds the recording methods.

| Method | Returns | Purpose |
|---|---|---|
| `canStartRecording()` | `ZoomVideoSDKErrors` | Checks whether recording can start |
| `startCloudRecording()` | `ZoomVideoSDKErrors` | Starts recording |
| `stopCloudRecording()` | `ZoomVideoSDKErrors` | Stops recording |
| `pauseCloudRecording()` | `ZoomVideoSDKErrors` | Pauses recording |
| `resumeCloudRecording()` | `ZoomVideoSDKErrors` | Resumes recording |
| `getCloudRecordingStatus()` | `RecordingStatus` | Gets the current status |

Only the last method returns a state rather than an error code.

## Status values

The guide lists five `RecordingStatus` values.

| Value | Meaning |
|---|---|
| `RecordingStatus_Start` | Recording has started |
| `RecordingStatus_Stop` | Recording has stopped |
| `RecordingStatus_Pause` | Recording is paused |
| `RecordingStatus_Connecting` | Connecting to the recording service |
| `RecordingStatus_DiskFull` | Recording stopped because storage is full |

A stopped recording is therefore described by two of the five values, and `RecordingStatus_DiskFull` is the one that names a reason.

## Reading an error from the first check

An error from `canStartRecording()` has three causes according to the guide: the user is not the host or has no recording permission, the account does not have cloud recording enabled, or recording is already under way. The guide recommends checking permissions and account settings in response.